**Where did `managed-agents-2026-04-01` come from? I never typed it.**

*I was reading the `--debug` output of `ant beta:agents list`, and it includes a header that isn't in my command or my environment. Is some config injecting it?*

The `ant` CLI itself adds it. Agents are a beta resource, so their commands sit in the `beta:` namespace, and commands there automatically send the `anthropic-beta` header that fits the resource. For agents, the trace shows:

```text
Anthropic-Beta: managed-agents-2026-04-01
```

You have nothing to set up and nothing to pass. The `--beta <header>` flag is meant only for overriding that default, for example to opt into a different schema version. Running `ant --debug beta:agents list` is a quick way to confirm the value that goes out.